**Q: Our repo's shared settings include values for `crossSessionInbound` and `isolatePeerMachines`. I thought the repo's value was final in Claude Code. Can an admin or an individual developer get around it?**

Yes, both can. Claude Code 2.1.361 (January 6, 2027) changed the precedence for these two settings, which concern messages between sessions. (`isolatePeerMachines` asks you before Claude messages your sessions on other computers.)

After that release:

- Managed settings override a repository's shared value.
- Settings passed with `--settings` override it as well.
- `.claude/settings.local.json` can set the shared value aside.

If a session isn't following the repository's value for either setting, check those three places.